**Post-incident review: blank replies from a Java writing tool on Claude Fable 5.2**

*Symptom.* Some users of a story-drafting tool, built with the Claude Java SDK on `claude-fable-5-2`, reported requests that ended without the draft they expected. The logs held nothing useful, because the code never looked at why a response had ended.

*Diagnosis.* The team added a check to the existing `client.messages()` call. A refusal shows up as `stopReason()` being equal to `Optional.of(StopReason.REFUSAL)`, and such a response carries structured information in `stopDetails()`:

```java
if (response.stopReason().equals(Optional.of(StopReason.REFUSAL))) {
    response.stopDetails().ifPresent(details -> {
        details.category().ifPresent(c -> System.out.println("Category: " + c));
        details.explanation().ifPresent(x -> System.out.println("Explanation: " + x));
    });
}
```

The details object, its category and its explanation are each an `Optional`, so the code unwraps them one level at a time. The affected requests turned out to be refusals.

*Cause.* The tool had never opted in to refusal fallbacks. On the Claude API a refused request simply stops unless the caller enables them, and new Claude Fable 5.2 code should include the server-side `fallbacks` parameter by default.

*Fix.* The parameter travels on the beta messages call together with the beta header `server-side-fallback-2026-07-01`. The team switched to the beta `MessageCreateParams` from `com.anthropic.models.beta.messages`, used with `client.beta().messages()`:

```java
MessageCreateParams params = MessageCreateParams.builder()
    .model("claude-fable-5-2")
    .maxTokens(16000L)
    .fallbacksDefault()
    .addBeta(AnthropicBeta.SERVER_SIDE_FALLBACK_2026_07_01)
    .addUserMessage(prompt)
    .build();
```

*Option considered.* One engineer wanted to pick the fallback model explicitly. That is done on the same beta builder by replacing `.fallbacksDefault()` with `.fallbacksOfFallbackParams(List.of(BetaFallbackParam.builder().model(Model.CLAUDE_OPUS_4_8).build()))`, where each `BetaFallbackParam` names one model. The team kept the default for the first release.